Days reduced to minutes for data analysis, forecasting and research: that is the change one 30-person firm reports from working with Claude. The same firm says repetitive tasks now run in the background instead of occupying a person's full attention, leaving staff free for higher-leverage work. These claims come from Blank Metal's Chief Revenue Officer, Elli Rader, who cited them in a Q&A with Anthropic when she called Claude a structural advantage for a small company.